Billing for the web fetch tool on the Claude API covers tokens and nothing else. Content that the tool retrieves from a webpage or PDF and adds to the conversation context is charged at standard token rates, with no additional charge for the tool. The response reports the number of fetches in `usage.server_tool_use.web_fetch_requests`. This example shows one fetch in a response with 25,039 input tokens and 931 output tokens:

```json
{
  "usage": {
    "input_tokens": 25039,
    "output_tokens": 931,
    "cache_read_input_tokens": 0,
    "cache_creation_input_tokens": 0,
    "server_tool_use": {
      "web_fetch_requests": 1
    }
  }
}
```